**Q: When a campaign's cost per lead is creeping up as spend rises, what does the ad-manager skill suggest in place of doubling the budget?**

A capped raise, a watch period and thresholds set in advance. The gotchas file of the ad-manager skill in Anthropic's Small Business plugin illustrates this with a saturating campaign, one whose audience is running out, where cost per lead went from USD 43 to USD 54. Its "good" response raises the budget 20% at most, to USD 2,200 a month, and watches cost per lead for two weeks. If the cost holds under USD 60, raise again. If it crosses USD 65, the audience is done and "new creative beats new budget." Those figures are sample data for that example.